A freelance designer named Tomás has an individual Claude Console account. He is bringing on two collaborators and hopes they can find him by their email domain when they sign up.

The Console feature that lets people find and join by email domain is called organization discovery, and it doesn't cover his account. It applies only to organization accounts on the Console, not to individual accounts.

Having an organization account isn't enough by itself either. An Admin has to enable organization discovery before the capability is available, which is done on the Console's Security page by turning on the Discoverable toggle for a domain. The feature is also unavailable to organizations that have single sign-on (SSO) enabled.